**Troubleshooting: Get Service Account Workspace Member (Claude API, beta organization API)**

This entry covers problems with `GET /v1/organizations/workspaces/{workspace_id}/service_accounts/{service_account_id}`, the call that fetches a service account's membership in a workspace.

*The call returns 400.* Check the state of the workspace named in the path. Requests for an archived workspace are answered with 400.

*The call returns 404.* Look at the service account instead. An archived service account produces a 404 from this endpoint. The two archive cases have different status codes, so the code hints at which side of the membership to examine: 400 points to the workspace and 404 to the service account.

*The credential is not accepted.* Confirm what kind of credential was sent. Admin API keys are not accepted here. The endpoint requires an OAuth access token with the `org:admin` scope, which comes either from running `ant auth login --scope org:admin` or from a workload identity federation rule.

*A membership comes back although nobody added the service account to the workspace.* This is expected when the workspace is the default workspace. If no explicit membership exists there, the endpoint returns the implicit membership, marked `implicit: true`. Once a service account has been explicitly added to the default workspace, the endpoint returns that explicit membership with the role assigned to it.